**Claude projects for reference materials**

A Claude project can hold reference materials so that a user can ask multiple questions about them while using fewer messages than uploading the materials each time would take. A research paper is a typical case: all the references are added to the project, and later questions draw on them. The saving comes from caching, since project content counts less against usage limits when reused. It lasts while the content is cached, and caches expire after a period of inactivity.